Before his team of advisors adds anything new to Claude, the operations lead at a wealth management firm keeps an inventory of exactly what each addition exposes. An advisor has asked for the Invesco for Advisors plugin from the Claude marketplace, so he needs the names of its tools for his spreadsheet. The plugin's marketplace listing shows three of them:

```
get_model_positions
get_models
get_referral_script
```

He records one row per tool under the plugin's name, copying each identifier exactly, underscores included. All three names begin with `get_`, two of them refer to models, and the third refers to a referral script. He took the list from claude.com/marketplace/plugins/invesco-for-advisors, the same page that carries the "Add to Claude" link.